**Q: Second-time founder here. What does Anthropic's Founder's Playbook see as the big traps before you start building?**

It names three challenges for the Idea stage, the research and validation phase that opens a startup: mistaking building for validating, premature scaling, and loss of objectivity. Anthropic's Founder's Playbook for AI-native startups treats this stage as the place where the most important work happens, because the most consequential mistakes are made there. It also points to a common thread: the majority of the stage's challenges involve moving faster than your understanding justifies. For that reason, the guide says founders who proceed with thoughtfulness and deliberation will see steady progress.